**Ran the Cowork message sweep and I can't find my Teams reply drafts in Teams. Broken?**

Nothing is broken; that's a limit of the workflow. In the Claude Cowork message sweep, which rounds up unread Slack, Teams and Gmail messages and drafts replies, Claude is able to save drafts in Slack and in Gmail. Microsoft Teams is the exception: Claude can't save drafts there. The Teams replies it wrote are in your chat with Claude, so look for them in that conversation. Claude can still read Teams chats for the sweep through the Microsoft 365 connector. Only saving the draft inside Teams is unavailable.